Read access to the chat database came through this morning, and the developer of a Claude-based coffee-subscription helper is ready to drop a few dozen conversations into the repo as test cases.

Access only shows that the data is available right now. Production transcripts become usable inputs for an eval (test inputs, a runner and a grader for the Claude app) after two questions are answered, and both come before any sample is pulled:

1. Will a retention policy force deletion of this data?
2. Does it contain PII (personally identifiable information) that can't sit in a repo?

With two noes and a comfortable app owner, the sample can be pulled. A yes to either rules out copying raw chats. The workarounds are storing only identifiers and fetching inputs at eval time, having the owner pull and anonymize a sample, or rewriting each input as a synthetic case.